`budget_tokens` is the Claude API parameter used for manual extended thinking, and Claude Haiku 5.5 doesn't accept that mode: a request for manual extended thinking returns an error. This is a breaking change from Claude Haiku 4.5. Code being migrated should replace `budget_tokens` with adaptive thinking, where Claude Haiku 5.5 determines when and how much to think. Adaptive thinking is already on by default for this model.